# Design note: letting measurements settle latency choices for a Claude agent

**Problem.** A Claude API agent has many latency levers, and testing all their combinations would exceed a reasonable budget.

**Method.** The Claude Cookbook's Latency Optimization guide (November 2, 2026) narrowed the field by sorting. Levers with no negative impact on cost or accuracy stay on. Levers that don't fit the use case are dropped. The rest form a shortlist, every combination of the shortlist is run, and each product picks the fastest setting that clears its quality bar. The metric differs by product: the guide's phone line optimized p90 TTFT (time to first token), and its chat agent optimized p50 TTLT (time to last token). Two measurements show how a lever earns a place in the first group.

**Stops.** A timeout, a turn cap and `max_tokens` each end a task from outside the model. Before setting them, count how often each would have fired on recorded tasks, because every such task would have ended without an answer. In the guide's sweep of 15,172 task runs on Opus 5.5, Sonnet 5.5 and Haiku 5.5, no run exceeded 60 seconds, no task used more than 8 of its 16 allowed calls, and 1 call reached 16,000 output tokens. The stops bounded the longest wait at almost no cost.

**What the user sees.** In the guide's memo test, the screen was empty for 64.5s without streaming. Streaming with the thinking `display` left at `"omitted"` brought that to 26.3s, and `"summarized"` brought it to 4.2s. Displaying thinking shouldn't alter how long the model takes to answer, and the small gaps in answer and finish time fell within run-to-run variance. The gain was in perceived wait, not task time.

Latency changes with service conditions, so these figures may not replicate from run to run.